The Productboard connector for Claude has three tools concerned with fields and one concerned with portals, all among its 11 tools that begin with `entities_`:

```
entities_list_entity_field_names
entities_list_field_options
entities_manage_field_options
entities_list_portals
```

The connector is listed in the Claude marketplace and lets Claude work directly with data in Productboard, a product management platform for customer feedback, features, initiatives and specs.